**Which models can hand off a refused request**

A podcast transcription company uses different Claude models for show notes, chapter titles and listener questions. Before a refactor, its lead engineer needs to know which of those jobs can have a refusal retried on another model by the API itself.

That capability is server-side fallback, a beta on the Messages API that needs the `server-side-fallback-2026-07-01` beta on each request. It supports ten models:

- `claude-fable-5-2`, `claude-fable-5-1` and `claude-fable-5`
- `claude-mythos-5-2` and `claude-mythos-5-1`
- `claude-opus-5-6`, `claude-opus-5-5` and `claude-opus-5`
- `claude-sonnet-5-6` and `claude-sonnet-5-5`

Jobs on any of these can set the `fallbacks` field. A job that requests a model outside the list should use client-side fallback, where the SDK does the retry.